Sofia inherited an app from a colleague who moved to another team. She needs to see what the Lovable project contains, what was edited over time, and what its analytics show. Her team plans work in Linear and talks in Slack. Commands for building, changing and querying the database do not seem to cover her questions.

The Lovable plugin for Claude Code reaches further than `/lovable:build`, `/lovable:iterate` and `/lovable:db`. It gives access to the full Lovable MCP toolset, the tools supplied by the official Lovable MCP server bundled with the plugin. That toolset includes project inspection, edit history, analytics and file uploads, along with external integrations with Linear, Notion and Slack. Sofia's three questions correspond to project inspection, edit history and analytics, and two of the listed integrations are services her team already uses.